The `ip-clause-review` skill, in the `ip-legal` plugin of Anthropic's claude-for-legal repository, states that a patent filed with incorrect inventorship is unenforceable, and that inventorship is unsettled when a consultant's AI tools contribute to an inventive concept. For patent assignment provisions covering potentially patentable work product, it has Claude check for an AI-use representation, a process for determining inventorship where AI contributed, and a disclosure obligation about AI use in the inventive process. If these are absent, it flags the gap and recommends an AI-use representation and inventorship protocol.